Bundling config, skills and actions together, instead of linking apps one at a time, is the shift Zapier saw taking place in how Cowork plugins and skills are structured. Joe Stych, who heads product marketing at Zapier, summed it up as a move from "connect one app" to "install a workflow" and said it fit Zapier's own approach to integrations. He was describing Anthropic's Claude Cowork in a customer Q&A.